**Worked Example: From an Exclusion Criterion to a Rescreen**

Consider a hypothetical Phase 2 drug protocol drafted from the NIH-FDA template for Phase 2 and 3 trials, an asset of the clinical-trial-protocol skill in Anthropic's anthropics/healthcare repository.

**Choosing exclusions.** Exclusion criteria are characteristics that make a person ineligible. The writer reviews the categories that Section 5.2 suggests: pre-existing conditions or concurrent diagnoses, concomitant medications or devices, known allergies, and other factors that would harm or raise risk for the participant or close contacts or preclude full adherence or completion. More criteria are added where design and risk call for them.

**Adapting the sample list.** The customizable list covers disallowed concomitant medications, specific devices such as a cardiac pacemaker, pregnancy or lactation, allergic reactions to components of the study intervention, and any physical or psychological condition or exam finding that precludes participation. Three further items need a time frame: febrile illness, treatment with another investigational drug or intervention, and smoking or tobacco use. The writer fills in each window.

**A failed screen.** A volunteer consents, and screening reveals a febrile illness inside the window. Having consented but not met a required criterion during screening, the volunteer is a screen failure. The example text of Section 5.4 describes screen failures as consented participants not subsequently randomly assigned to the study intervention or entered in the study.

**Rescreening.** Section 5.4 of the protocol states how screen failures are handled and, when applicable, the conditions and criteria for re-screening. The sample wording permits rescreening when the failure was due to a modifiable factor that the writer specifies. If this writer named recent febrile illness as that factor, the volunteer may be rescreened and should keep the participant number from the initial screening.